**The "Complete Deployment Workflow" example**

"Complete Deployment Workflow" is an example in advanced-workflows.md, a reference of the plugin-dev plugin's command-development skill. It chains four Claude Code slash commands: an initialize command, `/deployment-validate`, `/deployment-execute` and `/deployment-cleanup`. All four work with one state file, `.claude/deployment-state.local.md`. Each of the first three finishes by naming the command to run after it:

```markdown
Next: Run /deployment-validate
Next: Run /deployment-execute
Cleanup: /deployment-cleanup
```

According to advanced-workflows.md, the example demonstrates state management, sequential execution, error handling and clean separation of concerns across multiple commands.